**Q: The Cloudflare Containers demo in claude-quickstarts seems to dedupe webhooks only in memory. My reading is that this can miss a retry, but nothing breaks if it does. Is that so?**

That reading is right. The Worker deduplicates deliveries on the event ID in the memory of its isolate, the Cloudflare instance running it, and tracks "handled" and "in flight" separately. This is best effort, because Cloudflare may serve a retry from another isolate that has not seen the event. Nothing in the demo depends on the deduplication, for two reasons: claiming a work item is atomic on the server, and a session's container is get-or-create, so an existing container is reused.